Priya maintains the help content for a furniture retailer's support bot, and she wants a small app that pushes new articles, edits outdated ones and removes retired ones. She needs to know which permission her app should request from Zoom.

The classic Zoom OAuth scopes reference in the Zoom plugin (`partner-built/zoom-plugin` in Anthropic's knowledge-work-plugins repository) answers this under its Zoom Virtual Agent (ZVA) category. An OAuth scope is a named permission that an app requests. The one she needs is:

```
zva:write:km_kbs
```

The reference describes it as "View and manage your knowledge bases and articles" and lists four associated APIs:

- Create sync request
- Create article
- Update article
- Delete article

Publishing maps to Create article, editing to Update article, and retiring content to Delete article. Create sync request falls under the same scope. The APIs Get article, Get articles and Get sync are listed separately, under `zva:read:km_kbs`.